**Supported billing locations for Claude payments**

Anthropic's list of supported billing locations determines whether a payment method is eligible for processing on a Claude purchase. Two details are checked against the list: the payment method's billing address and its origin country. Both must be eligible. The billing address also has to match the origin country of the payment method. After a card decline, reviewing this list is one of the troubleshooting steps Anthropic suggests.